`npm install @anthropic-ai/sdk` installs the Anthropic TypeScript SDK, which gives TypeScript or JavaScript code access to the Claude API.

```bash
npm install @anthropic-ai/sdk
```

TypeScript 5.0 and above is supported. The minimum runtime versions are Node.js 20 LTS, Deno v1.28.0, Bun 1.0 and Nitro v2.6. For Node.js there is an added condition: the version must not have reached end of life (EOL). Cloudflare Workers and Vercel Edge Runtime are supported as well.